SDK major-version upgrade guides from Anthropic cover one job: upgrading the SDK package itself from one major version to the next. The guide held in an SDK's GitHub repository is the authoritative list of the changes involved in that step. For the Anthropic Python SDK, the guide covers 0.x to 1.x and is named `MIGRATION.md`, in the `anthropics/anthropic-sdk-python` repository.